Changing the contract of a chart tool in Anthropic's copilot-kit-ag-ui quickstart never calls for re-provisioning the Claude Managed Agent. The reason is where the tools are attached. They are absent from `agents/financial-assistant.md`, the file that defines the agent, and arrive per session as tool overrides, which the `@ag-ui/claude-managed-agents` adapter merges with the toolset the agent already has. A developer editing a visual tool contract therefore works in one file, `server/src/vizTools.ts`.